**Suggested prompts for the Fingerprint connector**

The Fingerprint connector, which links Claude to Fingerprint's device intelligence platform, comes with four example prompts in its Claude marketplace listing. They are "Show me bot traffic from the last hour.", "Is this signup spike part of a coordinated operation?", "Who are my most suspicious visitors and why?" and "Help me implement Fingerprint to protect my site." The first three concern investigation, and the last asks for implementation help.